**The `canceled` result type**

`canceled` appears as the result type of a request in a Claude Message Batch when a user canceled the batch before that request could be sent to the model. No charge applies to it. The label belongs to the individual request and not to the whole batch: a canceled batch finishes with `processing_status` set to `ended`, and it might also contain partial results for requests processed before the cancellation.